Noor's session quit at once with exit code 1 and an error naming a directory she didn't expect. Her script for building isolated copies had printed `../copies/feature-auth`, and she wasn't sure what that path was measured from.

The script is a WorktreeCreate hook, which creates the worktree for Claude Code and returns its location. Relative paths are accepted. Claude Code resolves them against the directory the hook ran in and collapses any `.` or `..` segments along the way. If the result isn't a directory Claude Code can enter, the session prints an error with that path and exits with code 1.

Noor should compare the path in the error with where her script really put the checkout. If she switches to an absolute path, it must contain no `.` or `..` segments, because Claude Code refuses those.